A market-research briefing tool has Claude search the web, run calculations and write summaries. Its bookkeeper wants one money figure covering all three activities, and token counts alone cannot supply it.

For a Claude Console organization, the Cost API endpoint of the legacy Usage and Cost API fits. `/v1/organizations/cost_report` gives service-level spending in USD for token usage, web search and code execution:

```bash
curl "https://api.anthropic.com/v1/organizations/cost_report?\
starting_at=2025-01-01T00:00:00Z&\
ending_at=2025-01-31T00:00:00Z&\
group_by[]=description" \
  -H "anthropic-version: 2026-10-21" \
  -H "x-api-key: $ANTHROPIC_ADMIN_KEY"
```

One category is absent. Priority Tier uses a different billing model, so its costs are excluded from this report; that usage is tracked through `/v1/organizations/usage_report/messages`. Amounts come as decimal strings in cents, and the call needs Admin API credentials. A brand-new integration should start from the Usage and Cost Analytics API, in beta.